To let a user add conditions of the form "WHERE column op value" in an interactive query playground, the recommended control is an Add button, which produces a new row made of dropdowns and an input. Choosing a join type (INNER/LEFT/RIGHT) or an aggregation (COUNT/SUM/AVG) calls for something simpler: one dropdown on each row. Both recommendations come from the control-type table in data-explorer, the template that Claude Code's Playground plugin provides for data and query building.